**Q: I found `rooms.md` in the Zoom plugin for Claude. What is it, and where does its content come from?**

It is an endpoint inventory for the Zoom Rooms API. The file belongs to the `rest-api` skill of the partner-built Zoom plugin in the GitHub repository anthropics/knowledge-work-plugins, at `partner-built/zoom-plugin/skills/rest-api/references/rooms.md`. It describes itself as authoritative for Rooms and says that it mirrors the official Zoom API Hub OpenAPI document for that product area, which is published as JSON at https://developers.zoom.us/api-hub/rooms/methods/endpoints.json. The paths it lists are relative to the base URL `https://api.zoom.us/v2`, and authentication is covered separately in `authentication.md`.